`source-extract` makes the Claude for Financial Advisors plugin's reads of a connected system. Before its first call it lists `providers/`, the directory of notes particular to each provider's system, and reads the folder for the system it was sent to. `research-read`, which searches a connected research platform for the topics a skill hands it, does the same for that platform.